**Why a cost page can return more rows than requested**

A Get Cost By Dimension response from the Claude API may contain more items in `data` than the page size asked for. That happens when `group_by[]` includes `cost_type` or `token_type`, because the extra rows these two dimensions split out are excluded from the row count. The page size is the `limit` parameter, which is 20 when omitted, 1 at its smallest and 1000 at its largest. This beta endpoint returns a 400 error to organizations with HIPAA readiness enabled.

```http
GET /v1/organizations/analytics/cost?starting_at=2026-09-01T00:00:00Z&group_by[]=product&group_by[]=token_type&limit=10
anthropic-beta: analytics-usage-cost-2026-08-24
```